Each government agency submits separately, but a company submits only once and doesn't reapply after that. The applying organization is the one where the company intends to use the program or the data retention exemption for Covered Models, the models that require data retention. These rules govern Verification Portal applications for the beta Enterprise Frontier Safeguards (EFS) program.